Anyone who can read a system prompt, a memory's content or an inline skill file in plain text has seen material that defines a Claude Managed Agents setup. When these are managed with the beta Anthropic Terraform provider, all three are kept unencrypted in Terraform state. The backend that holds the state therefore needs encryption and access control.